**Q: Someone edited our Claude Desktop permission policy, but the exported audit log CSV shows nothing about it. Did the export break?**

The export is fine; that event type just isn't in it. The zipped CSV from **Export logs** in the Enterprise Admin Console covers events like invitations, role changes, and group changes, and leaves out some administrator changes, including new API keys and saves of the Claude Desktop configuration and permission policies.

Those changes are recorded by the Activity Feed, the Compliance API's audit record, but only from the moment the Primary Owner turns on the **Compliance API** switch under **Organization settings > API**. That switch starts recording in every organization under the same parent organization, so check what it captures there first.